Users need somewhere to click before they can approve Linked billing in your app. Give them a link labeled "Link your Claude organization" and aim it at whichever back-end route of yours begins the approval, as in `href="/claude/billing/link"`, the value Anthropic chose for its sample. That labeled link is called the Linked billing button. It comes from Claude Platform OAuth, a Beta Service whose endpoints, parameters and behavior may change while the beta lasts and which might not suit production use.